The `content` list of the user message in the Claude Cookbook recipe "Using Haiku as a sub-agent" (March 13, 2024) carries an entire PDF and its instructions together. Python's `*` unpacking spreads one image block per page into the list, and a single text block containing `haiku_prompt`, the extraction prompt, follows them. Claude Haiku 5.5 therefore gets all pages in one Claude API message, images first and prompt last.

```python
messages = [
    {
        "role": "user",
        "content": [
            *[
                {"type": "image", "source": {"type": "base64", "media_type": "image/png", "data": png}}
                for png in base64_encoded_pngs
            ],
            {"type": "text", "text": haiku_prompt},
        ],
    }
]
```